**Managed Agents, TypeScript: how do I return my custom tool's output? What if it throws or returns nothing?**

Send a `user.custom_tool_result` event whose `custom_tool_use_id` is the ID of the call event. Anthropic's reference loop for Claude Managed Agents (beta) handles both edge cases:

```typescript
let text: string;
let isError = false;
try {
  text = await callTool(call.name, call.input, signal);
} catch (error) {
  text = `Tool failed: ${error}`;
  isError = true;
}
await client.beta.sessions.events.send(session.id, {
  events: [{
    type: "user.custom_tool_result",
    custom_tool_use_id: call.id,
    content: [{ type: "text", text: text || "(no output)" }],
    is_error: isError,
  }],
});
```

`callTool` is your own function. An exception from it becomes a `Tool failed: ...` text with `is_error: true`, so the call still gets an answer. Empty text is replaced with `"(no output)"`.